**`modelOverrides` in Claude Code**

`modelOverrides` is a Claude Code settings key that maps Anthropic model IDs to provider-specific model IDs, for example Amazon Bedrock inference profile ARNs. Once a model has a mapping, its entry in the model picker uses the mapped value when Claude Code calls the provider API. The value is an object whose keys are model IDs and whose values are provider model IDs. It can go in any settings file: user (`~/.claude/settings.json`), project (`.claude/settings.json`), local (`.claude/settings.local.json`) or managed settings. By default it is unset.

```json
{
  "modelOverrides": {
    "claude-opus-4-6": "arn:aws:bedrock:us-east-1:123456789012:inference-profile/example"
  }
}
```